**I ran `claude --settings team.json remote-control` hoping my settings would reach the remote sessions. It doesn't work. What's the right form?**

Move the flag. For Claude Code's Remote Control server, `--settings` has to come after `remote-control`, because global `claude` flags placed before the subcommand aren't carried over to the sessions the server creates:

```bash
claude remote-control --settings team.json
```

Written this way, the JSON settings file applies to the server's sessions at the same precedence as `claude --settings`. Two conditions apply. The value must be a path to a file, since a JSON string isn't accepted here, and you need Claude Code v2.1.321 or later.